# How to start a cloud recording with the Zoom Video SDK for Web

These steps follow the recording guide in the partner-built Zoom plugin (anthropics/knowledge-work-plugins repository). They use the recording client, the object returned by `client.getRecordingClient()` after joining a session.

**1. Confirm who is asking.** The guide states that control of cloud recording belongs to the host or manager alone. A regular participant's only part is to consent, so the start action should be offered to the host or manager.

**2. Check capability before anything else.** Cloud recording has to be enabled on the Zoom account, which is why the guide advises calling `canStartRecording()` ahead of any attempt to start.

```javascript
const recordingClient = client.getRecordingClient();
const canRecord = recordingClient.canStartRecording();
```

**3. Start inside try/catch and branch on the error type.** The guide's error-handling example tells failures apart by reading `error.type`:

```javascript
try {
  await recordingClient.startCloudRecording();
} catch (error) {
  if (error.type === 'INVALID_OPERATION') {
    // Recording not available or already recording
  } else if (error.type === 'INSUFFICIENT_PRIVILEGES') {
    // User doesn't have permission to record
  }
}
```

An `'INVALID_OPERATION'` error covers two situations: recording is unavailable, or a recording is already running. An `'INSUFFICIENT_PRIVILEGES'` error means that the user lacks permission to record.

**4. Collect the recording afterwards.** According to the guide, cloud recordings are found in the Zoom portal, and they show up in the account once the session has ended.